**Memory aid: Claude Platform announcements that shared a date in 2025**

Several Claude Platform release dates in August and September 2025 carried two announcements. Learning them in pairs makes the dates easier to keep.

*August 13: one countdown began and one requirement ended.* Anthropic deprecated the Claude Sonnet 3.5 models, `claude-3-5-sonnet-20240620` and `claude-3-5-sonnet-20241022`, and set their retirement for October 28, 2025. The recommended destination was Claude Sonnet 4.5 (`claude-sonnet-4-5-20250929`). On that day too, the 1-hour cache duration in prompt caching stopped needing a beta header.

*August 18: two releases for administration.* The Usage and Cost API let administrators monitor their organization's usage and cost data programmatically. Alongside it, the Admin API gained an endpoint for retrieving organization information.

*August 26: two follow-ups to the 1M token context window.* The window had launched in beta on August 12, 2025 for Claude Sonnet 4, on the Claude API and Amazon Bedrock. Two weeks later, Anthropic increased its rate limits for Claude Sonnet 4 on the Claude API, and the window became available on Vertex AI. The rate limit increase named only the Claude API.

*September 10: one for agents and one for organizations.* The web fetch tool arrived in beta to retrieve full content from specified webpages and PDF documents. The Claude Code Analytics API opened programmatic access to Claude Code usage metrics, aggregated by day, including productivity metrics, tool usage statistics, and cost data.

To test yourself, cover one half of each pair and recall it from the other half. Given "1-hour cache, no beta header," the answer is the Claude Sonnet 3.5 deprecation. Given "Vertex AI, 1M tokens," the answer is higher Claude API rate limits on that window for Claude Sonnet 4.